**Q: I keep seeing `user:master` among Zoom's classic OAuth scopes. What is it for, and how much does it reach?**

The `user:master` scope is for viewing and managing a sub account's user information, according to the scope reference in the Zoom plugin from Anthropic's knowledge-work-plugins repository. Its associated APIs include creating users, listing users, and getting, updating and deleting a user. It also covers updating a user's email, password, status and settings. Other APIs on its list get a user's token, revoke a user's SSO token, bulk update features for users ("Bulk update features for users") and switch a user's account ("Switch a user's account").